**Q: Which stopwatches should I run on a Claude API app? I want to know where the waiting happens, beyond the fact that it happens.**

Run four. Time to first token (TTFT) covers sending the request until the response starts. Time to first visible output runs until the first text or the start of a tool call arrives. Time to finish, also called TTLT, ends when the response is complete. Output speed, in tokens per second (OTPS), is the rate between the first token and the last.

Each measure points to a different source of delay. The verdict on latency is given per completed task, on the wait your application's users actually feel.